**Auto mode for Claude Code project threads on your computer**

Auto mode is what a Claude Code project thread uses when it runs on your computer through Remote Control. In this mode Claude runs commands and edits files in the thread's folder without asking you each time. If auto mode is unavailable or turned off in that computer's Claude Code, the thread runs without it, and any permission prompt it raises waits for your answer in the thread. Projects are in public beta on Pro, Max, Ultra, Team, and Enterprise plans.